After a defect turns up on part PN-4471-B, a quality technician needs to know how many pieces exist and where each batch physically sits so she can hold them.

The consolidated dataset contract of the claude-for-manufacturing plugin (anthropics/claude-plugins-official) answers this on the `inventory` tab, which has one row per part per location. Its quantity is what is on hand at that location. In the contract's worked example, 240 of PN-4471-B sit in finished goods at `FG-A12` and 60 are still at `WIP-CELL-B`. One part in two locations takes two rows, and those rows are what containment reads.

Production figures are recorded differently. On the `production_output` tab the quantities are `qty_good` and `qty_scrap`, each paired with `uom`, the unit of measure. One example row for work order WO-88201 shows 486 good and 14 scrap, in units of `each`.